Marta runs a reporting agent for a property management firm. Her external tool server sends back structured data and links to resources alongside its text. She reads only the text and has been picking the numbers out with regular expressions.

The TypeScript Claude Agent SDK has a place for the fuller result. For tools from an MCP (Model Context Protocol) server, named in the form `mcp__<server>__<tool>`, the `McpOutput` type covers the basic result: a string or an array of content blocks, depending on the server. When a result also carries `structuredContent` or resource links, she should look at `tool_use_result`. That object holds the `McpOutput` value in its `content` member, so the text or blocks she already handles are found at `tool_use_result.content`.

Her code should still guard that value, because an `McpOutput` may be `undefined` at runtime even though the exported type doesn't model this.